**Earlier task declarations do not carry over in MCP**

Suppose a Model Context Protocol client declared `io.modelcontextprotocol/tasks` on an earlier `tools/call` request and then sends another one without it. The server cannot rely on the earlier declaration. Under the Tasks extension in SEP-2663 (created 2026-04-27), the second request lacks the capability, so the server MUST NOT answer it with `CreateTaskResult`, the result that hands back a task to poll. For anything changed since SEP-2663 was finalized, the current specification applies.